**Case study: the customer who left to find her paperwork**

An insurer puts a Claude-powered support agent on its website. The team follows the two integration steps in order. First, it writes a simple API wrapper, using FastAPI (Flask is another example of a suitable choice) to expose the Python chatbot code as an HTTP service. In its first version the service takes the user's input and hands back the entire Assistant response. Second, the team builds a user-friendly web UI through which customers talk to the agent.

Three characteristics are suggested for a service of this kind: Server-Sent Events (SSE) for real-time streaming to the client, caching, and context retention. The team adds SSE early and postpones the other two.

A customer then asks for a detailed breakdown of coverage for her new car. While the answer streams in, she navigates away to look up a document. On her return she finds an empty chat window, and the agent has no record of her car.

Two separate gaps caused this:

- **The reply was never stored.** A streaming implementation should include a mechanism that saves the full response, so that someone who leaves and returns can still view it.
- **The conversation was not retained.** Context retention maintains the exchange across a departure and return, which is important for continuity.

The team closes both gaps. While revisiting the service it also implements caching, the remaining characteristic, which can improve response times and reduce unnecessary API calls.